**Message thread file handling: references, not copies**

A message thread does not make its own copy of the files in a conversation. This beta feature of the Claude Messages API, enabled with the `thread` parameter and the `message-threads-2026-08-12` header, stores the conversation on the server for a short time but holds each file by reference. Every file that the conversation uses, including one from an early turn, therefore has to stay available for as long as you keep using the thread.